**Where does the SDK's message thread helper keep the chat history? I'd like users to pick up a Claude conversation the next day.**

The history lives in memory, inside your process, for as long as the helper object exists. The helper for Claude's message threads beta (`client.beta.messages.thread(...)` in the Python SDK) saves that copy nowhere else. Once the object or the process is gone, so is its copy.

The server can't fill the gap either, because the API deletes every thread no more than 1 hour after its last use. For next-day resumption, or any conversation that has to outlive your process, your application must keep its own copy of every message. With that copy you can open a new thread by sending the full conversation in a create request.